**Timeline: INC-2029, a fictional incident in Anthropic's On-Call Kit**

The GitHub repository anthropics/oncall-kit keeps an invented incident thread at `test-fixtures/corpus/threads/INC-2029.md`. Its heading reads "INC-2029 — 2026-05-09 (FICTIONAL — test fixture)", so neither the team nor the outage is real. The story concerns deploy lag, meaning the gap between what has landed on the main branch and what the staging environment is running.

- **10:14 on 2026-05-09.** The staging deploy pipeline gets stuck. No alert fires. This time is known only in hindsight, from Dan Kovac's later check.
- **13:20.** Sam Wu spots the problem because a change from that morning has not been deployed. Sam asks whether staging is "3 hours behind main" and tags `@ci-oncall`.
- **Next, with no timestamp.** Dan Kovac investigates and confirms: "staging deploy pipeline stuck since 10:14, nothing alerted."
- **After that.** Dan writes, "kicked the stuck step; catching up now."
- **The message marked `[+49m]`.** Dan reports that staging has caught up and adds: "note: we have no alert on deploy lag for staging. humans were the alarm today."

About three hours separate the stall from its discovery, and the thread gives the reason directly: the made-up team had nothing monitoring how far staging trailed main, so detection depended on a person noticing. The thread ends with Dan's note and does not show anyone adding the missing alert.

The On-Call Kit itself puts Claude in a team's incident channel to investigate alerts and post a first-pass diagnosis with a link behind every claim. Anthropic marks the repository as a reference implementation that is not maintained and does not accept contributions.